**Who can enable computer use for a Claude organization**

An Owner or a Primary Owner has to act before one new beta feature becomes active in a Claude Team or Enterprise organization. Until a person in either role switches it on for the organization, the feature remains off. Anthropic is releasing it to those two plans through a gradual rollout, and the feature is computer use.